Checking whether a model can be used on workers you host yourself comes down to finding its ID in this list: `claude-haiku-4-5-20251001`, `claude-opus-4-5-20251101`, `claude-sonnet-4-6`, `claude-opus-4-6`, `claude-opus-4-7`, `claude-opus-4-8`, `claude-mythos-preview`, `claude-sonnet-5`, `claude-opus-5`, `claude-mythos-5`, `claude-fable-5`, `claude-mythos-5-1`, `claude-fable-5-1`, `claude-mythos-5-2`, `claude-fable-5-2`, `claude-haiku-5-5`, `claude-sonnet-5-5`, `claude-opus-5-5`, `claude-sonnet-5-6` and `claude-opus-5-6`. These are the supported models for self-hosted Claude Managed Agents workers, in beta on the Claude API and Claude Platform on AWS.